`_template/PREFLIGHT.md` is the list of items that Anthropic staff go through when adding an entry to claude-code-playground, the Anthropic DevRel team's collection of Claude Code setups, skills and demos. Staff must work through every item in it. CONTRIBUTING.md attaches a stopping rule to this step: "If any item is not a clear yes, stop and ask before opening a pull request."